Safe areas, the regions of an MCP App that Claude's own interface doesn't cover, apply beyond mobile. On web and desktop, Claude's composer (the message input) can overlay the bottom of an app that's shown inline in the conversation. For that reason, developers of MCP Apps should avoid putting interactive controls flush against any edge.